The `ncr-writeup` skill in the Claude for Manufacturing plugin prefers measured conditions in a nonconformance report, such as "Hole diameter 0.512 in" over "hole too big." Some findings are subjective, though, and the skill's own example is "surface looks wrong." For these it does three things: it captures the finding as observed, sets the subjective flag, and notes that no measurable requirement was cited.